**Session thread ID format (Managed Agents on Amazon Bedrock)**

Session thread IDs in the beta Claude Managed Agents API on Amazon Bedrock begin with the prefix `sthr_`. On the session thread object, both `id` and a non-null `parent_thread_id` follow this pattern:

```
^sthr_(local_)?01[1-9A-HJ-NP-Za-km-z]{22}$
```

After `sthr_` comes an optional `local_`, then the digits `01`, then 22 characters drawn from the listed set of digits and letters.